**Update Bundle Plugins validates additions as a group**

Update Bundle Plugins checks only added plugins, meaning those the Bundle doesn't already hold. If any of them fails the conditions for adding, the request returns `400` with `plugin_not_available` and the Claude Tag API stores nothing from it. Plugins already on the Bundle skip validation. Organizations with restricted changes might be unable to add any plugin at all. The API is a beta feature, offered only to Claude Enterprise organizations.